**Making a writable path appear at the top of a Mac's filesystem**

Memory stores for self-hosted Claude Managed Agents sessions (beta) land under `/mnt/memory`, yet the macOS root volume cannot be written to. The workaround, carried out with administrator rights, puts the real files on the writable data volume. You create `/System/Volumes/Data/mnt/memory` there, then have macOS present `/mnt` as a symbolic link to `/System/Volumes/Data/mnt`. The definition of that link is one line added to `/etc/synthetic.conf`.